Proposals #1335, #1442 and #1597 are transport-layer proposals for the Model Context Protocol (MCP) that SEP-1686 (Tasks, created 2025-10-20) reviewed as an alternative to a new data-layer primitive. They address connection resilience, request retry semantics and stream management for the sHTTP transport. SEP-1686 called them valuable improvements that can mitigate many scaling and reliability challenges of requests that take extended time. It concluded that they were insufficient on their own for task use cases, because data-layer concerns remain even with perfect transport reliability.